A leftover environment setting that names a deleted profile was harmless in v0 of the Claude API TypeScript SDK, which moved past it. With `@anthropic-ai/sdk` v1, a client that relies on that `ANTHROPIC_PROFILE` value fails when it makes its first request. The no-argument form of `loadConfig()` shares the client's credential order and fails in the same manner. In both cases the exception to expect is `AnthropicError`.